**I'm new to self-hosted sandboxes. My session has been queued for ages with no error. Shouldn't it have failed by now?**

A queued session in Claude Managed Agents (beta) waits; it doesn't fail. Staying queued means that no worker is claiming work for the environment.

Look at two fields from `GET /v1/environments/{environment_id}/work/stats`. `workers_polling` is the number of workers that polled in the last 30 seconds, and `depth` is the number of items waiting to be claimed. With the Python SDK, run this outside the worker host with your organization API key:

```python
import os

import anthropic

client = anthropic.Anthropic()

stats = client.beta.environments.work.stats(os.environ["ANTHROPIC_ENVIRONMENT_ID"])
print(f"workers_polling={stats.workers_polling} depth={stats.depth}")
```

If `workers_polling` stays at 0 and your worker uses an environment key, confirm that `ANTHROPIC_ENVIRONMENT_KEY` and `ANTHROPIC_ENVIRONMENT_ID` are set on its host.